`otel` and `propagation` are two OpenTelemetry packages that appear in Go tracing code for the Anthropic SDK. The `otel` package, imported as `go.opentelemetry.io/otel`, provides `otel.SetTracerProvider`, `otel.SetTextMapPropagator` and `otel.Tracer`. The `propagation` package, imported as `go.opentelemetry.io/otel/propagation`, provides `propagation.TraceContext` and `propagation.HeaderCarrier`.

```go
import (
    "go.opentelemetry.io/otel"
    "go.opentelemetry.io/otel/propagation"
)
```

A line such as `otel.SetTextMapPropagator(propagation.TraceContext{})` draws on both imports at once.